**The objection deadline warning in `subpoena-triage`**

The `subpoena-triage` skill in the litigation-legal plugin of Anthropic's claude-for-legal repository carries a warning about timing. Objection deadlines, it says, often run from the earlier of two points: the compliance date, or a fixed number of days after service. For that reason Claude is told not to default to a single number without checking the applicable rule and its local variant, and to use the deadlines identified in the Step 0 research.